Before starting deep debugging on a Zoom Probe SDK integration, a developer can work through a short preflight check. Anthropic's knowledge-work-plugins repository on GitHub holds one inside its partner-built Zoom plugin, under the path `skills/probe-sdk/RUNBOOK.md`. The skill itself is entered through `SKILL.md`; this companion file describes its own role as a recommended operational convention rather than a file the skill requires. Its title is the Probe SDK 5-Minute Preflight Runbook.